**Q: Hang on, why would my `.bashrc` greeting end up in a Claude Code hook's output? I was sure hooks never load my profile, because they don't run in an interactive shell.**

You're half right. Claude Code does run hooks in non-interactive shells, but that doesn't always keep the profile out. Git Bash still sources it, and so do some configurations, such as `BASH_ENV` pointing at `~/.bashrc`. Whatever the profile prints then lands on stdout before your hook's JSON. For a hook that isn't async, Claude Code reads output not starting with `{` as plain text, so the JSON is ignored. Wrap the profile's `echo` statements so they run only in interactive shells.